**Q: We pay per token for Claude Code today. How would I work out whether subscriptions come out cheaper?**

Compare last month's actual spend with a projected cost for each tier. The Claude Code ROI guide in Anthropic's claude-code-monitoring-guide repository sums `claude_code.cost.usage` over the last 30 days and counts active users as distinct `user.account_uuid` values with at least one session. It multiplies that count by its per-user prices: $20/month for Claude Pro (1x capacity), $100/month for Claude Max 5x and $200/month for Claude Max 20x.

```
currentMonthlyCost = sum(claude_code.cost.usage) over last_30d
activeUsers = count(distinct user.account_uuid) where claude_code.session.count > 0
proTierCost = activeUsers * 20
maxTier5xCost = activeUsers * 100
maxTier20xCost = activeUsers * 200
subscriptionSavings = currentMonthlyCost - recommendedTierCost
```

In this pseudocode, projected savings are the current pay-as-you-go monthly cost minus the cost of the recommended tier.